**Where a Code session feedback report ends up**

A zip file in `~/.claude/feedback-bundles/` contains what a user wrote about a Code session plus that session's transcript, after Claude Code has stripped known API keys and tokens. Anthropic doesn't receive it, and for SSH sessions it sits on the remote host rather than the device. In Claude Desktop 20.3155.0 or later on third-party (3P), users create these reports by choosing **Send feedback** or entering `/feedback`.